**Q: I'm new to administering Claude Enterprise. Is there a way to handle our users and their groups from a program instead of the claude.ai settings screen?**

There is. User management for a Claude Enterprise organization, meaning managing its members and groups from code, is done with the Admin API.

Each member has one Claude Enterprise organization role, such as primary owner, organization owner or user. Groups connect members to custom roles, and they belong to the parent organization, which holds a company's linked Claude organizations.

Your program needs a credential before it uses the Admin API. An Enterprise Admin API key manages the organization through the APIs its scopes cover. For setting up the organization itself, start in Organization settings in claude.ai.